`IZoomSDKRendererDelegate` is the Zoom SDK class that Linux C++ code subclasses to capture raw video, overriding `onRawDataFrameReceived(YUVRawDataI420 *data)`. The Zoom plugin's Raw Recording guide describes the frames as I420 (YUV 4:2:0) contiguous planar data. Its example writes the Y plane first, width × height bytes, then the U and V planes, each (width/2) × (height/2) bytes:

```cpp
class VideoRawDataDelegate : public IZoomSDKRendererDelegate {
public:
    void onRawDataFrameReceived(YUVRawDataI420 *data) override {
        int width = data->GetStreamWidth();
        int height = data->GetStreamHeight();
        yuvFile.write(data->GetYBuffer(), width * height);
        yuvFile.write(data->GetUBuffer(), (width/2) * (height/2));
        yuvFile.write(data->GetVBuffer(), (width/2) * (height/2));
    }
};
```